Before checking an Amazon Bedrock deployment of Claude Desktop on 3P that uses in-app AWS sign-in or a named AWS profile, put one or more models in the **Models** list. The app cannot discover models on its own with this kind of credential. The check finishes any outstanding AWS sign-in and then has the app's Claude Code runtime send a brief request to one of the listed models. To run it, click **Test connection**.